"Account limit reached" is the message that Anthropic's Verification Portal shows when an organization has used up its allowance of linked cloud accounts on Claude Platform. By default, an organization can link 10 accounts on each cloud. Organizations that are linked together in the portal share that limit, so their accounts count against the same 10 per cloud.